Picture a chat application that has displayed three paragraphs from Claude Opus 5.6 (`claude-opus-5-6`) when the connection fails. The application keeps those paragraphs, puts them in the user message of a fresh Messages API request along with a direction to continue, and then streams the remainder. These three steps make up the capture-and-resume strategy as it works on Claude 4.6 and later models. Had the request relied on structured outputs or strict tools, the application would have to throw the fragment away and resend the request.